A CAD designer hears that quoting will touch the shop's models. He fears an old part file will be altered, and the estimator's laptop often has no modelling software running.

Step 7 of the `rfq-to-quote` skill in the Claude for Manufacturing plugin builds an internal estimating model in Autodesk Fusion according to each line's geometry path. Path C2 builds from the drawing. Path B takes a prior part's model and saves it as a new document, and the prior model is never overwritten. Path A works from text specs and yields a ROM (rough order of magnitude) only, never a firm quote. Path C1 imports a STEP file and treats it as unverified. An integrity check runs before and after every CAD step.

If Fusion is missing, the skill uses hand-entered features or no design step, labels that, and does not stop at step 7.